**What applies when minors use a product built on Anthropic's models?**

Letting minors interact directly with Anthropic's models through a product brings extra requirements for the developer. Anthropic requires additional safeguards for that audience. Possible measures include verifying age, moderating and filtering content, setting up monitoring and reporting, and meeting regulatory compliance and disclosure requirements, and the range is not limited to these four. The document that a developer in this position should consult is the Guidelines for Organizations Serving Minors.